A status line keeps prompt caching savings intact when it goes at the end of the newest user turn, after the last cache breakpoint, the marker for where the cached prefix ends. Anthropic tried that position on August 18, 2026, with a 25-token line in a 20-issue triage job on Claude Sonnet 5 using the 5-minute cache. Three runs averaged $0.59 USD, ranging from $0.55 USD to $0.61 USD. A later re-run with the same configuration came to $0.61 USD.